**I'm writing a parser for the reply. What does the Claude API send back after I remove a service account from a workspace?**

A successful Delete Service Account Workspace Member call (`DELETE /v1/organizations/workspaces/{workspace_id}/service_accounts/{service_account_id}`) returns 200 with an object of three fields:

```json
{
  "service_account_id": "service_account_id",
  "type": "service_account_workspace_member_deleted",
  "workspace_id": "workspace_id"
}
```

The `type` is `service_account_workspace_member_deleted`. The fields `service_account_id` and `workspace_id` are strings holding the IDs named in your delete request. Because they echo your input, don't read them as confirmation that something changed. Removal is idempotent, so an already removed membership also returns 200, and a delete against the implicit default-workspace membership returns 200 while that membership persists.